**Questions and answers about the Motley plugin**

*Who makes Motley?*
Motley Stories AG makes it. The plugin's entry in the Claude marketplace credits the company with the line "Made by Motley Stories AG".

*Did Anthropic build it?*
The credited maker is Motley Stories AG, not Anthropic. Anthropic's name appears on the entry as a label: Motley is marked "Anthropic verified".

*What kind of data does it work with?*
It works with the user's business data. The marketplace description addresses the user directly and speaks of "your business data".

*How does a query reach that data?*
According to the description, queries go through a semantic layer, which it characterizes as being made of shared metric definitions. The exact phrase is "a semantic layer of shared metric definitions".

*Is querying the only thing Motley does?*
No. The description adds a second use, which is to power reports, dashboards, and automations. It states that these are powered with live data.

*Which needs match what Motley describes?*
Two needs match. One is asking questions of business data on the basis of metric definitions that are shared. The other is feeding live data into a report, a dashboard or an automation.

*Where is it listed?*
Motley appears among the plugins in the Claude marketplace, at claude.com/marketplace/plugins/motley.